# Questions and Answers on the Zoom GraphQL Beta

The answers here reflect the GraphQL reference that ships with the partner-built Zoom plugin, a Claude plugin in anthropics/knowledge-work-plugins. GraphQL is a query approach in which a client asks one endpoint for exactly the data it needs.

**Can anyone use it?**
Not without signing up. Zoom's GraphQL API requires an explicit beta signup, available at https://beta.zoom.us/key/GRAPHQL.

**Where can queries be tried out?**
In the Playground at https://nws.zoom.us/graphql/playground, which is also limited to those with beta access. It offers a schema explorer, embedded documentation, query history, and an interactive editor that auto-completes and highlights syntax.

**What else limits the beta?**
Besides the signup, the reference names three things. Not every REST endpoint is available, features may change, and the documentation covers less than REST's does.

**What kind of work suits GraphQL?**
Prototyping and exploring the API is one case. The reference also suggests it for bandwidth-sensitive mobile apps, for data that links users, meetings and webinars, for combining multiple related queries in a single request, and for selecting particular fields from complex nested data.

**When does the reference point to REST instead?**
It does so when production stability is critical, since GraphQL is a beta, and when all 600+ REST endpoints are needed, since GraphQL covers only part of them. REST is also its choice for simple CRUD (create, read, update, delete) applications, for work that requires HTTP caching, and for teams that do not know GraphQL.